# Troubleshooting: looking up a Claude API federation issuer

This entry covers three checks for work with the Get Federation Issuer endpoint, `GET /v1/organizations/federation_issuers/{federation_issuer_id}`. A federation issuer is the Claude API's record of an external OIDC identity provider that the organization has registered.

**"My Admin API key doesn't work on this endpoint."**
That is expected, since Get Federation Issuer refuses Admin API keys. The credential it requires is an OAuth access token, and the token needs the `org:admin` scope. Run `ant auth login --scope org:admin` to get one, or use a token that comes from a workload identity federation rule. If you already send an OAuth access token, confirm that its scope is `org:admin`.

**"I'm not sure what belongs in the path."**
The last path segment is the `federation_issuer_id` parameter, a string holding the issuer's ID. You can recognize such an ID by its `fdis_` prefix; `fdis_01SDCCSbTxrXDpWc1phhtcfK` is a sample. The issuer object also has a `name` field and an `issuer_url` field, but the lookup goes by ID.

**"I want to confirm that the registration fits my provider's tokens."**
Retrieve the issuer and read its `issuer_url`. Then read the `iss` claim in a JSON Web Token (JWT) from the provider and compare the two strings. The Claude API requires an exact match between `issuer_url` and `iss`, so any difference between them means the requirement is not met.